**Where should the rows-per-request slider stop?**

A developer adds a slider to an airline caterer's admin tool so operators can choose the batch size for any list. She drags it too far on one list, sees this error, and considers capping every list at that number:

```text
limit: Input should be less than or equal to 1000
```

That figure describes only the endpoint she called. In the Claude Compliance API each list endpoint has its own `limit` range, and a value above the maximum returns a 400 `invalid_request_error` containing that endpoint's maximum. No one ceiling applies across the API, so 1000 cannot be assumed for a different list.

The slider needs a bound per endpoint, taken from the parameter constraints on the matching Compliance API reference page. When the error appears, lower `limit` to the stated number or less and resend.